The `data-consolidate` skill in Anthropic's Claude for Manufacturing plugin says four of its inputs have no connector and never will. Each arrives as an export to the Microsoft 365 folder: actual production output from the MES (CSV or XLSX), downtime events from the MES or historian (CSV), inspection/quality results from the quality system (CSV or XLSX), and planning/schedule data from the planning tool (CSV or XLSX). The skill calls file-only the designed path, not the degraded one. Assets and maintenance work orders come from the CMMS connector, or else from the maintenance export.